Three edits cover the gap between a hand-written HTTP client for the first-party Claude API and one that reaches Claude through AWS. Point the client at `aws-external-anthropic.{region}.api.aws`, switch the authentication method to AWS SigV4 or an API key for the AWS offering, and add the `anthropic-workspace-id` header that names the target workspace. Endpoint paths need no rewrite, because the service on the other end, Claude Platform on AWS, serves the same API endpoints as the Claude API.